**Making a request fail when the model isn't available**

Some users prefer an error over a retry on a different model when their account can't use the model they asked for. Getting that result in Claude Code takes two steps. One is to remove any fallback model chain, which means dropping the `--fallback-model` flag and the `fallbackModel` setting if either is in use. The other is to set this value:

```bash
CLAUDE_CODE_DISABLE_MODEL_ACCESS_FALLBACK=1
```